Whether a Tres Finance ERP rule is submitted as the default rule or as a custom rule depends on one key in `rules.json`. Setting `is_default` to true produces an `upsertRule` input of `type: "DEFAULT"`; leaving the key out, or setting it to false, produces `type: "CUSTOM_RULE"`. The rule below has no `is_default`, so it becomes a custom rule, and its `is_ignore: true` is sent as `isIgnore: true`.

```json
{
  "name": "Spam",
  "conditions": {
    "tags": ["SPAM"]
  },
  "accounts": {},
  "is_ignore": true
}
```

These conversions are defined by the TRES Finance plugin's `tres-erp-rule-suggestions` skill.